**Entries under `--channels` still face the allowlist**

Suppose a Claude Code command includes both `--channels` and the development flag. The channels named with `--channels` get no exemption from the approved allowlist, which every channel must be on to register during the research preview. (A channel is an MCP server that brings external events to Claude.) The exemption is granted per entry, so an unlisted custom channel has to be passed directly to `--dangerously-load-development-channels` while you build and test it.